**Q: A colleague and I both want to maintain the same status page that Claude Code published. How would she make changes from her own machine?**

Make her an editor, which is possible on Team and Enterprise plans. The page is an artifact. Open its share dialog, add her, and select **Editor** as her role.

She then publishes new versions the same way you would update the artifact from another session. In Claude Code she gives Claude the artifact's URL, or attaches it from the `/artifacts` list. Claude pulls the current content and republishes it with her changes. Everyone who has the page open sees each update live.